Two scores for the same antibody, labelled heavy–linker–light and light–linker–heavy, should not be counted as independent observations. They come from joining an antibody's heavy and light variable domains with a (Gly₄Ser)₃ linker in each order, a workaround for a screen that takes a single chain per binder. These single-chain Fv constructs were built specifically for the Binder Gauntlet back-tests page; they match no marketed format, and the deposited structures resolve no linker.